`inference_geo` is a result field of `GET /v1/organizations/cost_report`, the legacy Claude API cost endpoint, and it reports the inference geo used. Its values are `"global"`, `"us"` and `"not_available"`. It matches the `inference_geo` parameter of the requests when they set one, and otherwise the workspace's `default_inference_geo`. Models that don't support specifying `inference_geo` produce `"not_available"`. The field is always `null` if the report isn't grouped by inference geo.